To check a novel for continuity errors, a manuscript tool slices the book into chunks and sends them to its agent as a long series of messages. The developer would rather give the agent the whole document to open and search.

Adding files in Claude Managed Agents (beta, header `managed-agents-2026-04-01`) fits. It has two parts: upload the file, then mount it in the sandbox, where it can be read and processed. The manuscript becomes a file that the agent works on directly.

Results travel the other way. The agent writes output to `/mnt/session/outputs/`, and the Python SDK lists those files by session ID:

```python
files = client.beta.files.list(scope_id=session.id, betas=["managed-agents-2026-04-01"])
```

A report can appear a few seconds after the session goes idle. If it is missing, list again after a short delay.